Google sometimes keeps delivering an older version of the beta Claude for Google Workspace extension to a particular Docs, Sheets, or Slides file. The first step is a reload of that file followed by opening Claude again; when several minutes pass without a change, come back to it later. Users recognize this situation by the wording "This document's Claude add-in script is out of date".